**"Managed configuration is invalid" in the Claude Desktop log**

*Q: Rolling out Claude for Government. Log line: "Managed configuration is invalid; local settings are disabled until it is fixed". Meaning?*

A: Claude Desktop found a managed profile on the device but could not read any of the values in it. The line can appear in `main.log` or in the diagnostic report. The profile itself needs correcting and redeploying.

To find what to correct, generate the diagnostic report: from **Help**, choose **Troubleshooting**, then **Generate Diagnostic Report**, and click **Export to file**. In the saved `.zip` file, `managed-config.txt` lists what the app could not parse under `Parse errors`.